No participant may be enrolled until approval has been obtained for the protocol and also for the consent form. Later protocol amendments cannot be implemented until the Institutional Review Board (IRB) has reviewed and approved them. What goes to the IRB includes the protocol, the informed consent form(s), recruitment materials and all participant materials. These commitments appear whichever wording is chosen, since they are part of both template compliance statements in the clinical-trial-protocol skill in Anthropic's anthropics/healthcare repository.